**Q: We agreed on our weights as a team, and I honestly don't see the fuss. Why does the Claude for Manufacturing trade study skill care so much about varying them?**

The trade-study-report skill reasons that trade study weights are subjective. Its own illustration is that "somebody decided cost was 30% and weight was 25%." A recommendation delivered with no sensitivity check, meaning no test of how the ranking changes as the weights move, hides exactly how much that choice of weights mattered. For this reason the skill calls the sensitivity analysis its most valuable part, and also the part most often skipped. Its description says that a recommendation with no sensitivity check "is a spreadsheet, not a decision."